**Spelling of the allowed hosts field across SDKs**

*Porting a Claude Managed Agents setup to Go and Java. Is it `allowed_hosts` everywhere?*

The casing changes with the language. The list is called `allowed_hosts`, but four SDKs spell it in their own style:

| SDK | Name |
| --- | --- |
| Java | `allowedHosts` |
| PHP | `allowedHosts` |
| C# | `AllowedHosts` |
| Go | `AllowedHosts` |

So your Go port needs the capitalized `AllowedHosts`, and your Java port needs `allowedHosts` with a lowercase first letter. All three spellings refer to the same networking list on an environment in Claude Managed Agents (beta). Under `limited` networking it also governs web search and web fetch, which return no pages or search results when it lists no hosts.